**Who decides whether a given call runs in the background with Claude's async tools: me, Claude, or the API?**

Your application decides, call by call. On the Claude API, with a model that supports async tools, a custom tool call becomes async when you answer it first with a running result (a `tool_result` with `"status": "running"`). The policy behind that choice is yours. Three examples:

- Treat a tool as always slow and give each of its calls a running result.
- Start the tool, and send a running result only if it still hasn't finished a few seconds later.
- Hand the choice to Claude by adding an input to your own tool, such as `run_in_background`.

That last input is one that you define. It isn't a built-in API field.